How much testing should a property-inspection startup budget for its model upgrade? It has two products on Claude Fable 5.1: a report-drafting agent on Claude Managed Agents and a tenant chat whose own code swaps tools in and out between turns.

For the prefix check, only the tenant chat needs work. On Claude Fable 5.2 and Claude Mythos 5.2, that check returns a 400 error when anything before a thinking block has changed since the model produced it. Nothing changes when Claude Code, claude.ai, Claude Managed Agents, or the Claude Agent SDK builds the requests, so the drafting agent is unaffected.

Self-built code that changes the system prompt, tools, or history should be tested before the switch. From Claude Fable 5.1, follow the prefix check section of the migration guide. From Claude Mythos 5.1, follow "Migrating to Claude Mythos 5.2 from Claude Mythos 5.1".